The Claude Academy connector can be set up by hand when it is not yet in the connector directory of Claude on the web and desktop, the list reached through Customize → Connectors and Discover. In that case, add it as a custom connector, give it the name "Claude Academy", and enter the URL https://academy.claude.com/mcp. That address is the connector's read-only Model Context Protocol (MCP) server.